# Design note: how a Claude Code cloud session gets its environment

Claude Code uses one set of cloud environments across the Desktop app, the Claude mobile app, claude.ai/code, `claude --cloud` in the terminal, cloud scheduled tasks, and Claude Tag, and any of them can route to a self-hosted environment as well. What varies by surface is how one environment is chosen.

**A single environment.** With only Default available, there is no choice to make and every session runs there.

**Desktop app, mobile app, and claude.ai/code.** A session that the user starts runs in the environment the selector shows. When the user has not picked one, an organization default set by an Owner fills the selection. Project threads follow a separate rule and use the environment named in the project's settings.

**The CLI.** Claude Code resolves the environment in this order:

1. `--environment <environment-id>` with a self-hosted `ccpool_` ID, passed when dispatching the session. It applies to that invocation and requires v2.1.224 or later.
2. The environment picked with `/remote-env`.
3. The Anthropic-hosted environment, if the user's list includes one.
4. The first entry in the list that is not a bridge environment, which is an entry Remote Control registers to represent the user's own machine.

The flag has one restriction to remember. Anthropic-hosted IDs, which start with `env_`, are rejected there, which leaves `/remote-env` as the way to aim a CLI-started session at an Anthropic-hosted environment.